**If a model is covered by our Anthropic ZDR terms, it's automatically covered on Amazon Bedrock too. Correct?**

That assumption can be wrong. AWS's program for zero data retention (ZDR) might not include every model that your terms cover, so verify your models before you set the account's retention mode to `none`.

For each model that you use, other than Claude Fable, send the request under "Check a model's effective mode and allowed modes" in [AWS's data retention guide](https://docs.aws.amazon.com/bedrock/latest/userguide/data-retention.html). Only the `bedrock-mantle` endpoint has that request. When `allowed_modes` includes `none`, the account can use the model with ZDR. When it doesn't, leave the mode unchanged and contact your Anthropic account team. An account or project that serves Claude Fable keeps its mode too, because `none` can block that model.